The Ralph Wiggum technique, the continuous AI loop methodology behind the Ralph Loop plugin for Claude Code, is described as "deterministically bad in an undeterministic world," according to the plugin's help command. The help command explains the phrase this way: the technique's failures are predictable, and that predictability enables systematic improvement through prompt tuning.